`settings.autoMode.hard_deny` is a setting that arrived in version 2.1.136 of Claude Code, Anthropic's agentic coding tool for the terminal. It holds rules for the auto mode classifier, which is the part of auto mode that evaluates actions. A rule placed under `hard_deny` blocks unconditionally: it applies regardless of user intent and regardless of any allow exceptions.

```
settings.autoMode.hard_deny
```